Whether a brief may rest on lower-confidence authority is a partner's call. For that reason, when a query to Westlaw, CourtListener, Trellis, Descrybe or a firm's own research platform comes back thin or empty on a needed authority, the drafting assistant should say what it found and halt. Patching the hole from a web search or from what the model remembers requires asking first. Anthropic's brief-section-drafter skill, in the claude-for-legal litigation-legal plugin, gives Claude this instruction under the heading "No silent supplement."